**Q: An agent can trigger denials all day for free, so I'd guess openshell-policy caps its denial logs somehow. True?**

It does, for that reason and because the ledger (`state/ledger.jsonl`) shares the disk. In the openshell-policy reference in anthropics/claude-quickstarts, each session's denied network decisions go to `state/denied/<profile>/<session>.jsonl`, and two limits apply. A line over 2,000 characters keeps its head and its tail and is marked `truncated`; the tail is preserved because the sandbox supervisor's reason for the denial comes last. The session's file as a whole stops at 5 MB, and its last record is marked `full`.